**Two security habits for Claude in GitHub workflows**

Look over any changes Claude makes before you merge, and give each workflow no more access than its task requires. As an example, a workflow that answers `@claude` mentions uses `contents: write`, while a pull request review workflow uses `contents: read`. Both habits are security practices for the Claude Code GitHub Action, and the access level is set in the job's `permissions` block.